**Preventing surprise when personal Claude accounts are deactivated**

Employees who signed up for Claude with a work email lose those personal accounts when their company claims its domain for Claude Enterprise, and their 30-day migration window opens as soon as the claim is initiated. To keep anyone from learning this after the account has disappeared, the admin notifies these members first. For example, an IT lead with about forty affected members might send the warning two weeks before initiating the domain claim.